Some Claude Code features are valuable yet hard to find unaided, and an engineer who has already decided to use the tool will want to learn them. The official Quickstart and Common workflows pages cover such features briefly, so they are the place to send that engineer. The Claude Code champion kit leaves this deeper learning to those pages and describes the team's champion as a warm introduction, not as the team's onboarding program.